A freelance motion designer is weighing whether a video plugin for Claude offers real styling controls or only joins clips. She wants to see what it can put onto a scene, such as color treatments, movement, or animated lettering.

The tool list on the Claude marketplace listing for Picsart Media Studio is the place to check. Its tools carry the prefix `picsart_media_`, and six of them are "apply" tools:

```
picsart_media_apply_effect
picsart_media_apply_gradient
picsart_media_apply_look
picsart_media_apply_motion_preset
picsart_media_apply_scene_template
picsart_media_apply_text_animation
```

The names refer to effects, gradients, looks, motion presets, scene templates, and text animations. Looks and templates also appear in the plugin's description, which says it turns plain-language requests into editable scenes using built-in templates, looks, and transitions. The listing presents these tools by name, without individual descriptions.